After Zoom returns an authorization code to an app that sent a code challenge, the app trades the code for an access token. It posts four parameters (`grant_type`, `code`, `redirect_uri` and `code_verifier`) with the header `Authorization: Basic {Base64(ClientID:ClientSecret)}`. The full request is `POST https://zoom.us/oauth/token?grant_type=authorization_code&code={CODE}&redirect_uri={REDIRECT_URI}&code_verifier={VERIFIER}`. In the zoom-oauth skill of the Zoom plugin in anthropics/knowledge-work-plugins, this step is the token exchange with PKCE, Proof Key for Code Exchange.